Pulling 60 days of Claude cost history needs at least two requests, and a full week at one-minute resolution needs at least seven. These counts follow from the range limits of Claude Platform's beta Usage and Cost Analytics API. One request may span 31 days at most. With `time_bucket_width=1m`, which returns per-minute buckets, the maximum shrinks to 24 hours, so longer ranges have to be split.